An analyst can have queries and answers drafted before even reading the incoming message, while still checking each one before it goes out. Claude Cowork does this with a scheduled task, started from Scheduled in the sidebar or with the `/schedule` command in the prompt. An hourly version that uses the Data plugin's `/write-query` skill looks like this:

```
/schedule Every hour, check #analytics-requests for new questions, run /write-query on each one, and write the draft answer to Analytics/Inbox/<thread-id>.md for me to review before it goes back.
```